**Briefing: What Community Leaders of claude-code-playground Are Responsible For**

*Governing document.* CODE_OF_CONDUCT.md in anthropics/claude-code-playground, the GitHub repository where the Anthropic DevRel team keeps Claude Code setups, skills and demos, sets out the duties below. The file is titled "Contributor Covenant Code of Conduct" and is an adaptation of Contributor Covenant version 2.1.

*Core duty.* Community leaders are responsible for both clarifying and enforcing the standards of acceptable behavior. Where they deem behavior inappropriate, threatening, offensive or harmful, the document says they will respond with appropriate and fair corrective action.

*Moderation powers.* Removing, editing or rejecting a contribution that is not aligned with the Code of Conduct is described as both a right and a responsibility of leaders. It extends to comments, commits, code, wiki edits, issues and other contributions. Leaders will communicate their reasons for a moderation decision when that is appropriate.

*Incoming reports.* People who encounter abusive, harassing or otherwise unacceptable behavior may bring it to the community leaders responsible for enforcement, the maintainers named in the CODEOWNERS file, or to GitHub using its content reporting tools. The document promises that every complaint will be reviewed and investigated promptly and fairly. Each leader is obligated to respect the privacy and security of whoever reports an incident.

*Choosing a consequence.* Leaders follow the Community Impact Guidelines when they decide what should happen after an action they deem a violation. These guidelines drew their inspiration from Mozilla's code of conduct enforcement ladder and have four numbered levels:

1. Correction
2. Warning
3. Temporary Ban
4. Permanent Ban